Carmen's TypeScript pet-adoption matcher imports `@anthropic-ai/sdk`. She notices that Claude Code answers her SDK questions in detail although she never switched anything on. In a second, still empty repository, she wants the same help and isn't sure how to get it.

What she is seeing is the `claude-api` skill, an Agent Skill bundled with Claude Code that supplies Claude API reference material. It activates by itself when a project already imports an Anthropic SDK, which explains the first repository. It also activates when a developer asks Claude to help build something with the Claude API, so describing her goal in the empty repository is enough. To call it directly, she types the slash command:

```text
/claude-api
```

General programming tasks and code importing other AI SDKs, such as OpenAI's, don't activate it.